A fifth-grade teacher in Houston plans from TEKS, the Texas standards, and does not want a lesson plan dotted with codes from a system her school does not use.

The math reference of Anthropic's `k12-lesson-differentiation` skill has an output rule for this. When a Common Core (CCSS) standard serves as a proxy prerequisite for a non-CCSS framework, Claude is told to use plain-language descriptions instead of CCSS codes in the main teacher plan body. The Differentiation Overview reads: "Below-tier scaffolds build from prior understanding of [concept description], the prerequisite for [grade-level concept]." The code moves to a single footnote at the bottom: "* Prerequisite grounding uses CCSS [code] as the closest aligned standard for TEKS [teacher's code]." The reference states the aim outright: "A Texas teacher's plan should not contain CCSS codes in prominent positions."